The test matrix for a genealogy research tool has thirteen rows, one per model the tool offers on Microsoft Foundry (hosted on Anthropic). Each test adds a new operator rule midway through a family-tree conversation. A developer is about to copy the matrix for a second deployment on Amazon Bedrock (bedrock-runtime).

One row has to go. The tests exercise mid-conversation system messages, meaning `role: "system"` entries placed inside `messages`. Microsoft Foundry (hosted on Anthropic) and Claude Models on Google Cloud (Google managed) share a thirteen-model list for this feature, and Amazon Bedrock (bedrock-runtime) lists twelve of them. Claude Mythos 5 is the single model left out. Claude Mythos 5.2 and Claude Mythos 5.1 appear on both lists.

The developer deletes the Claude Mythos 5 row and keeps the rest. The Bedrock tests must also call InvokeModel, since the feature is not offered through Converse there.